**`sshHostAllowlist` in Claude Desktop**

`sshHostAllowlist` is a managed-only setting that limits the hosts a Claude Desktop SSH session can connect to. Only the Desktop app reads it; the Claude Code CLI doesn't. The value is an array of hostname patterns. By default the key is unset, so any host is allowed, except that SSH sessions are off by default with a third-party provider. An empty array turns SSH sessions off.